A 403 Forbidden from the Claude Compliance API is the expected response when a key starting with `sk-ant-admin01-` calls an endpoint whose scope it cannot hold. Reading chats is one example, since that needs `read:compliance_user_data`. The prefix marks a Console Admin API key, whose reach in the Compliance API ends at the Activity Feed, Safety Cases, and Safety Notices.